**What layers does the Zoom plugin suggest for a macOS Meeting SDK app?**

Four. The macOS architecture reference in the Meeting SDK skill of the partner-built Zoom plugin, a Claude plugin for planning, building and debugging Zoom integrations kept in the anthropics/knowledge-work-plugins repository, lays them out this way. The app shell is the AppKit/Swift UI integration layer. The meeting coordinator is the state machine for joining or starting a meeting. The SDK service/controller layer consists of the `ZoomSDK` class together with its service delegates. Last comes a backend signing/token service, which keeps signing and token work on the server side instead of in the desktop app.